Aisha organizes events in Los Angeles, and she wants her planning agent's searches for venues and caterers to be suited to that area. Her developer looks for a way to tell the search roughly where she is.

The Anthropic Terraform provider's `anthropic_beta_agent` resource, which defines a Claude Managed Agents agent, has `tools.agent_toolset_20260401.configs.web_search.user_location` for this. It gives an approximate user location for localizing search results. Its four fields are optional strings: `city` is a city name, `region` is a region or state name, `country` is a two-letter ISO 3166-1 country code in uppercase, and `timezone` is an IANA timezone identifier such as "America/Los_Angeles".

```terraform
# under tools.agent_toolset_20260401.configs
web_search = {
  user_location = {
    city     = "Los Angeles"
    region   = "California"
    country  = "US"
    timezone = "America/Los_Angeles"
  }
}
```

The country is written "US" because the code must be uppercase.